# Design note: introducing the Anthropic SDK for Go into a service

**Purpose.** Our Go service will send short user questions to the Claude API. This note records how we add the Anthropic SDK for Go, which terms cover it, and what request pattern we start from.

**Dependency.** We add the SDK explicitly and at a named version, v2.27.0, so that the version in use is a deliberate choice:

```sh
go get -u 'github.com/anthropics/anthropic-sdk-go/v2@v2.27.0'
```

**Licensing.** Apache License, Version 2.0 governs the project. Two exceptions remain from its earlier MIT License: releases that predate the switch from MIT are still MIT-licensed, and so are third-party contributions that were merged before the switch. Our dependency inventory lists Apache 2.0 together with these MIT exceptions.

**Request pattern.** Calls follow the SDK's basic pattern, where `client` is a value created by `anthropic.NewClient`:

```go
message, err := client.Messages.New(context.TODO(), anthropic.MessageNewParams{
	MaxTokens: 1024,
	Messages: []anthropic.MessageParam{
		anthropic.NewUserMessage(anthropic.NewTextBlock("What is a quaternion?")),
	},
	Model: anthropic.ModelClaudeOpus5_6,
})
```

**Building messages.** The question text is never assigned to `Messages` as a bare string, because that field of `anthropic.MessageNewParams` holds a slice of `anthropic.MessageParam`. Getting from a string to a slice element takes two constructors: `anthropic.NewTextBlock` for the text, and `anthropic.NewUserMessage` around the block. We put both steps in one helper of our own, which returns the slice:

```go
func userMessages(question string) []anthropic.MessageParam {
	return []anthropic.MessageParam{
		anthropic.NewUserMessage(anthropic.NewTextBlock(question)),
	}
}
```

Call sites then write `Messages: userMessages(question)` and keep `MaxTokens: 1024` and `Model: anthropic.ModelClaudeOpus5_6` as in the basic pattern.